**Three questions about Claude Platform traffic, and where each answer lives**

Consider a language-tutoring product whose finance lead asks how Claude is being used. The request contains three questions.

The narrowest is what a single call consumed. The response of the Claude API's Create a Message endpoint includes a `usage` object, and that object reports cache token counts and thinking token counts. The endpoint's reference defines it alongside the other response fields, the stop reasons and the streaming event types.

The second question is about totals over time. The Usage and Cost Analytics API answers it with usage and cost endpoints that accept dimensions and filters. It requires a beta header. Which credentials apply is specified by organization type and by platform. Date ranges and time buckets are limited, and data freshness is documented, which matters when the report covers recent days.

The third question is which profile a request belongs to. User Profiles is the feature that attributes requests to profiles. The page `how-user-profiles-work` says who needs profiles, `attribute-requests` shows create and attribution code for each SDK, and `manage-profiles` shows update and delete code. Two further pages set conditions: `platforms` states the rules on each cloud platform, and `check-eligibility` covers which customers are eligible for zero data retention.

If the tutoring product runs on Claude Platform on AWS, one more check applies. IAM, the AWS access-control system, governs API capabilities there, and the IAM actions reference lists the action names, resource ARNs (AWS resource identifiers) and example policies that each capability requires.